**From repeated explanations to a workspace, an agent and a benchmark**

Scientists who are tired of describing their research to Claude again and again, who want a weekly report on newly published papers in their field, or who need to know whether a newly released model handles their work better can build a tool for each need. The results are a workspace that holds their research context, a paper-finding agent and a benchmark of five tasks, all made during the Claude Academy course AI Fluency for Scientists (beta).